**Attach (Claude Code agent view)**

Attaching is the step that takes you from Claude Code's agent view into one of your background sessions. Agent view, opened with `claude agents` and currently in research preview, lists each background session as a row. Select a row and press `Enter` or `→` to attach. The list is then replaced by the full interactive session, and Claude posts a short recap of what happened while you were away.